**How do I decide whether a running call needs closing?**

*Sometimes my service drops a conversation halfway: a user cancels, or the process shuts down. An async tool call on the Claude Messages API (`claude-opus-5-6`) may still be `running` at that point. What's the rule of thumb?*

Ask whether you can still send the call's real outcome. If you can, keep the call open and send that result when it's ready. If you can't, end the call with a `failed` `tool_result`.

The API never requires a call to end, so this isn't about validation. The trouble appears if the conversation is sent again later. The call's state is read only from the conversation, its latest result still says `running`, and Claude might wait for a result that never arrives.